**How to get OpenTelemetry spans from Claude into your own tools**

Anthropic's OpenTelemetry export is a beta feature that sends traces, which are groups of records called spans, to a platform you choose. These steps cover what to check and where spans come from.

1. **Confirm that your platform accepts OTLP.** OTLP is the OpenTelemetry protocol, and the export delivers traces to any platform that accepts it.

2. **Decide which spans you want.** There are two places that produce them: the Claude SDK and the API itself.

3. **For SDK spans, check your language.** The Claude SDK emits spans in seven languages: Python, TypeScript, C#, Go, Java, PHP, and Ruby.

4. **For spans from the API itself, use the Claude Console.** Add an OpenTelemetry destination there. The Console has an OpenTelemetry page with an "Add destination" button, and the page can show a trace destination with the status Healthy.

As an example, suppose a team writes its service in Go and runs a platform that accepts OTLP. Go is one of the seven languages, so the Claude SDK can emit spans for that service. If the team also wants spans that originate at the API, it adds an OpenTelemetry destination in the Claude Console.